**Decision guide: choices Claude makes in a catalog refresh**

The catalog refresh is the bulk product pass in the seo-ai-visibility skill of Anthropic's small-business plugin. These are four decision points its instructions settle for Claude.

*Does the method change if the store is not on Shopify or Wix?* It does not. Work then runs from a CSV export, but products are scored the same way, ranked by revenue the same way, and reviewed in the same batches. One thing changes, which is that the store owner clicks import on the corrected file.

*Should Claude add `Product` schema straight away when the markup step arrives?* It should look first. `Product` schema with `Offer` is structured data describing an item for sale, and most store platforms already generate it. Claude checks what is present so that it does not create a second block that conflicts with the first.

*Which details may go into the markup?* The test has two parts: a detail has to be true, and it has to be visible. The details that the instructions list are:

- price
- availability
- brand
- SKU
- ratings, under the condition below

*May a rating be included?* A rating qualifies only when it comes from real reviews on the page. Without such reviews, it stays out of the markup.

Marking up a price is separate from changing it. The batch rules of the same refresh tell Claude never to touch price, inventory, variants or publish status, since the skill edits only how products are described.